**Q: I assumed my Claude Managed Agents async tools client could only exit with `Session idle: end_turn`, but the last line showed some other word. Is the Python loop broken?**

No, that assumption is too narrow. Look at the condition that the client applies to idle events on the session's stream:

```python
case "session.status_idle":
    if event.stop_reason.type != "requires_action":
        print(f"Session idle: {event.stop_reason.type}")
        break
```

The check excludes one value only: `requires_action`, which signals a call that waits on you. Every other stop reason on a `session.status_idle` event gets printed and ends the loop, and `end_turn` is just one of them. To interpret a different stop reason, read the Managed Agents (beta) documentation on how a thread goes idle after a stop.